**Q: I'm new to building Zoom Apps and keep seeing names like `inMeeting` and `inChat`. What's the full list, and what does each one mean?**

Those names are running contexts, the values that tell a Zoom App which surface of the Zoom client it is loaded in. The Zoom Apps SDK reference in the partner-built Zoom plugin, in Anthropic's knowledge-work-plugins repository, lists eight of them:

| Context | Surface |
|---|---|
| `inMeeting` | Meeting sidebar |
| `inMainClient` | Main client panel |
| `inWebinar` | Webinar sidebar |
| `inImmersive` | Layers full-screen |
| `inCamera` | Camera mode |
| `inCollaborate` | Collaborate mode, a shared state context |
| `inPhone` | Zoom Phone call app surface |
| `inChat` | Team Chat sidebar |

An app finds its current value in the `runningContext` property that `zoomSdk.config()` returns.